Claude's Developer Platform is what Anthropic says health startups can use to build products for medical scribing, chart reviews, and clinical decision support. To illustrate ambient scribing for clinical documentation, Anthropic's healthcare page shows a sample note with illustrative data. The note is generated from a visit recording and lists ICD-10 and NPI Registry as the connectors used. Before the signature step it raises two review flags: a medication flag to confirm the benzonatate dosage given patient history, and a billing flag to verify that the E/M level matches the documentation.